**Where do I see my Claude API rate limits? A colleague said "Developer Console" and another said "Claude Console", and now I'm confused.**

Both are pointing you to the same place: the Rate Limits tab in Anthropic's console. The evaluation answers in the Claude Cookbook guide "Retrieval augmented generation" (July 2, 2024) show the same split, with one answer saying "Developer Console" and the other "Claude Console". The judge in that run, Claude 3.5 Sonnet, treated the difference as a minor wording variation. The tab was released on June 27, 2024, alongside the Usage and Cost tabs.